Finding what is worth rolling up in a TRES Finance ledger takes two moves. First, aggregation queries show which groups of sub-transactions, defined by wallet, asset and direction, hold the most repetitive volume. Second, those groups are examined for discriminating filters, optional conditions that narrow which sub-transactions a rule would claim. Together these moves form the core analysis of tres-rollup-rules, a skill in the TRES Finance plugin for Claude Code, where they appear as Step 2, Discovery.